Chattermill is a plugin listed in the Claude marketplace on claude.com, at https://claude.com/marketplace/plugins/chattermill. According to its listing, the plugin connects an AI agent to Chattermill customer feedback. It comes with two components, the Chattermill MCP server and a skill named chattermill-best-practices, and users sign in to the server with their Chattermill account.